**Comparison: age, marketing and mobile testing in Proxy Mail QA**

The Claude marketplace listing for the Proxy Mail QA plugin says that it hands out a test address, passes back the code or link as soon as an email lands (never the remainder of the message), and says why an email failed to come. Three of its skills, each built for one testing job, apply the service in different directions: who the user is, what the app sends to promote itself, and which platform the app runs on.

| Skill | What it tests | Notable detail |
|---|---|---|
| `age-and-region-testing` | Age gate, parental consent, 18+ or 21+ content, country rules | Test accounts that each have an exact age or a country |
| `marketing-email-testing` | Marketing and offer emails | Welcome coupons and checkout, one offer per person, unsubscribing that sticks, welcome series timing |
| `mobile-sign-up-testing` | Sign-up, email verification codes, magic links, password resets | iOS, Android, React Native, Expo and Flutter apps |

Country matters to two of the three. In `age-and-region-testing`, a country is a property that a test account can carry, as an age is, with under 13 and teenagers among the ages mentioned. In `marketing-email-testing`, it appears as consent rules by country, one of the items checked for marketing and offer emails.

The mobile skill is defined by platform. It uses disposable Proxy Mail QA inboxes, and driving the iOS Simulator is one of the ways it carries out its tests.